**`ToolError` text and local paths**

`ToolError` messages from your URL policy, file policy or `confirm` callable are delivered to Claude exactly as written in the beta browser toolset of Anthropic's Python and TypeScript SDKs, so keep local paths out of them. The SDK also leaves local paths unhidden in a member's error text, in the line returned by an action like `left_click`, in a failed download's error, and in a dismissed dialog's message. Inside driver members (action methods), catch exceptions and raise `ToolError` (throw it in TypeScript) with text you wrote.